# Questions about S3 paths and URIs in Bedrock Managed Agents sessions

These answers concern the `s3_mount` (folder) and `s3_object` (single file) resources of the beta Create Session request, `POST /anthropic/v1/sessions`, for Claude Managed Agents on Amazon Bedrock.

**Can a folder be mounted at `/mnt/workspace/data`?** No. An `s3_mount` may not use `/mnt/workspace` or any path below it; `/mnt/data` works. An `s3_object` is different: its `mount_path` is the file's full path, such as `/mnt/workspace/input.csv`, and only `/mnt/workspace` itself is excluded.

**Which characters can a `mount_path` contain?** Letters, digits, `.`, `_`, `-` and `/`, starting under `/mnt/`. Segments, the text between slashes or after the last one, cannot be empty, "." or "..", and each holds 255 characters at most. The whole path is limited to 1024 characters and must not end in `/`.

**Is `s3://acme-data/` a valid mount URI?** It is not, because an `s3_mount` URI needs one or more folder names, as in `s3://acme-data/inputs/`. Its limit is 1024 characters after any `{session_id}` is filled in.

**Does an access point alias work?** Neither type takes one. Supply the name of a general purpose bucket.

**How does `{session_id}` work?** Send those characters unchanged, and the service inserts the session's ID when it creates the session. In a mount URI the variable can be a folder name. In an object URI it can stand for any name after the bucket, provided it is the entire name: `s3://acme-data/{session_id}/input.csv` is fine, while `run-{session_id}` is not.

**Does `"mount_as": "read_only"` lock the folder?** It sets the starting mode only. Sandbox code may be able to remount it, and can call S3 as the execution role of the sandbox named in `environment_id`, not the `execution_identity` role. Withhold write access from that execution role to keep the folder read-only.